Feedback in the Claude Code VS Code extension can be off even when no organization policy disables it. From Claude Code v2.1.284 on, the environment can switch it off too, and trying to open a problem report then brings up the notice `Feedback is turned off by your organization's policy or this environment's settings.` Check for two environment variables, either of which has this effect: `CLAUDE_CODE_DISABLE_NONESSENTIAL_TRAFFIC` and `DISABLE_FEEDBACK_COMMAND`.